**A limit in dollars, applied per session**

When the question is "how much money may this agent session spend?", the answer on Claude Managed Agents is a hard cap expressed as a dollar amount and attached to that session. The feature providing it is the session budget. Mind the unit when entering the figure: amounts are in cents, so a developer who wants a $20 ceiling writes "2000", while "20" would mean twenty cents.